# Change proposal review: rewording instructions for one team's Slack channel

**Proposal.** The billing team wants Claude to look for an open issue before filing one in their channel. They suggest this Python call against the Support tools Bundle, using the Claude Tag API (beta, available only to Claude Enterprise organizations):

```python
import anthropic

client = anthropic.Anthropic()

bundle = client.beta.organization.claude_tag.bundles.update(
    "capp_011CZkZjLP1cWxj5EtMmdgbq",
    instructions="Look for an open issue before you file one.",
)

print(bundle.instructions)
```

A Bundle is a named set of access with optional instructions for Claude, attached to Slack channels or workspaces.

**Finding 1: the reach is wider than intended.** Support tools is attached to three channels. A Bundle has one instruction text for all of its attachments, so sessions that start after the update would get the new sentence in all three. Sessions already under way would not get it anywhere.

**Finding 2: the call overwrites.** `update` takes the `capp_` ID first, and the `instructions` value replaces what is there. The current text, "Check the support runbooks before you answer a customer question.", would disappear unless it is sent again with the new sentence. An empty string would clear the instructions entirely.

**Finding 3: there is a better place for it.** A channel or workspace has instructions of its own, separate from any Bundle's. Guidance meant for a single channel belongs there, through Claude Tag settings.

**Finding 4: constraints apply.** Bundles have rules and limits covering text, attachments, and which Bundles the API can't change. Any Bundle edit should be checked against them.

**Decision.** Put the sentence in the billing channel's own instructions and leave the Bundle as it is.